**Q: Yesterday's system prompt update made our Claude Managed Agents agent worse. While I debug, can new sessions run on the earlier config? (Python)**

Yes. Pin them to the earlier version by passing `agent` as an object of type `agent` with an explicit `version`, which is an integer:

```python
session = client.beta.sessions.create(
    agent={"type": "agent", "id": agent.id, "version": agent.version},
    environment_id=environment_id,
)
```

For a rollback, put the number of the known-good version in `version`. Versions are immutable and numbered sequentially from 1, so the older configuration is still there unchanged. Both `agents.create()` and `agents.update()` return `version` in their response, so store it alongside the agent ID. A plain string ID won't help in your situation, since it always selects the latest version, which is the one that regressed.